**Model support for Claude API refusal responses**

Refusal responses on the Claude API (status 200 with `stop_reason: "refusal"`) are supported by twelve models in five families:

| Family | Model IDs |
| --- | --- |
| Haiku | `claude-haiku-5-5` |
| Sonnet | `claude-sonnet-5-5`, `claude-sonnet-5-6` |
| Opus | `claude-opus-5`, `claude-opus-5-5`, `claude-opus-5-6` |
| Fable | `claude-fable-5`, `claude-fable-5-1`, `claude-fable-5-2` |
| Mythos | `claude-mythos-5`, `claude-mythos-5-1`, `claude-mythos-5-2` |

A client that calls any of these IDs should check `stop_reason` to learn whether a safety classifier declined the request.